**In the Computer Toolset Quickstart, sending `shift+a` through `key` should give me a capital A, right? And how do modifiers work with clicks?**

It won't. The example VNC driver in anthropics/claude-quickstarts doesn't handle a letter under a held shift, so `shift+a` types `a`. Otherwise the `key` tool accepts three forms: a key name such as `Return` or `Page_Up`, a single character, or a chord, meaning a key combination such as `ctrl+s`.

For clicks, a modifier chord placed in the click's `text` is held down during the click. A click sent without a coordinate acts wherever the pointer last was.